**The active credential isn't `Google Cloud`: what to clear**

If `ant auth status` reports something other than `Google Cloud` although the project and workspace ID are set, a higher-ranking setting may be present. In the `ant` CLI (use 1.43.0 or later), several ordinary options take precedence over the configuration for Claude Models on Google Cloud (Anthropic managed). In the environment, look for `ANTHROPIC_AUTH_TOKEN`, `ANTHROPIC_PROFILE` and `ANTHROPIC_API_KEY` and unset them. On the command line, drop `--profile`, `--auth-token-stdin` and `--api-key-stdin`. A single one left in place is enough to win.